**Zero is the wrong way to ask for no wait**

Developers who want an immediate look at a self-hosted environment's work queue might try a wait of 0 milliseconds. The work poller in Claude Managed Agents (beta) allows numbers only between 1 and 999, so a non-blocking check is expressed as null: `None` in Python, `null` in TypeScript, `param.Null[int64]()` in Go. Assign that value to `block_ms` (TypeScript: `blockMs`; Go: `BlockMs`), the option for how long each poll waits.